For months, an IT coordinator at a logistics company has kept a hand-edited spreadsheet of the Slack channels that were configured for Claude, and it keeps drifting out of date.

His company is on a Claude Enterprise plan, so he can get the inventory from the Claude Tag API, the beta API for setting up Slack channels for Claude. The request that finds a single channel also lists them all: call `GET /slack_channels` with `slack_workspace_id` and omit `slack_channel_id`.

```bash
curl \
  "https://api.anthropic.com/v1/organizations/claude_tag/slack_channels?slack_workspace_id=T01ABCD2EFG" \
  -H "x-api-key: $ANTHROPIC_API_KEY" \
  -H "anthropic-version: 2026-10-21" \
  -H "anthropic-beta: experimental-claude-tag-2026-10-21"
```

The result covers every channel that is set up in that workspace. Lists hold 20 items by default, so for a larger workspace he sends the response's `next_page` value as `page` until `next_page` is `null`.